An elevator maintenance firm unlocks an AI troubleshooting assistant for technicians who have finished a Claude course. The developer's check treats anyone with a finish date as done and throws an exception on unexpected values.

Claude Academy enrollments from the Admin API answer the question through `status.type`. A value of `completed` means that the member completed the course, and that status is final.

```python
def finished(enrollment):
    return enrollment["status"]["type"] == "completed"
```

This Python test fixes both flaws. The date is an unreliable signal, because `status.completed_at` exists only on a `completed` status and can be `null` there when the date isn't known, so a real graduate could be locked out. Unknown values need no exception either: Anthropic can add statuses, and code should treat one that it doesn't recognize as not completed.